**Five mistaken beliefs about resending Claude's thinking**

These corrections apply to Claude models with preserved thinking, the feature that determines which thinking blocks from earlier turns Claude can use when code returns them.

**"A detour through another model destroys the reasoning."** It survives unless the application deletes it. The API leaves messages untouched, and a block dropped for one request isn't counted as a change to the conversation. After Claude Fable 5.1, then Claude Opus 5.5, then Claude Fable 5.1 again, the last request reads Claude Fable 5.1's own blocks along with the one Claude Opus 5.5 wrote.

**"A new model is a good moment to rewrite the prompt."** The system prompt, tools and earlier messages should stay the same across a switch. Changing them fails the prefix check, which covers everything before a block, and the request can get a 400 error. A model that doesn't accept system messages is the exception, and any switch might select one.

**"Models change only when my code says so."** Routers, fallbacks after a refusal and server-side fallbacks all switch models, and a model from another provider can take a turn. The whole conversation should still be sent. Turns containing a `fallback` block follow a separate rule on which blocks to leave out.

**"Changing accounts or clouds means starting over."** Such a move works like a model switch, so the full history keeps going with each request. One caution applies: in Claude Code and the Claude Agent SDK, a conversation from another organization can get a 403 error.

**"An unedited history on a compatible model always keeps its thinking."** The API can also drop blocks whose originating account isn't in good standing.